A developer who wants to see both transports of an MCP (Model Context Protocol) server handled in a single file can find that pattern in Anthropic's anthropics/skills repository. One environment check decides the mode: `TRANSPORT=http` selects Streamable HTTP, and anything else leaves the server on stdio.

```typescript
if (process.env.TRANSPORT === "http") {
```

The program wraps a placeholder "Example API" through a pair of tools named `example_search_users` and `example_get_user`. It is the complete example of the mcp-builder skill's Node/TypeScript MCP Server Implementation Guide (SDK v2).